Two calls to a flight search tool returned different answers, and Devendra cannot tell whether he typed something differently or the server behaved differently. He has been squinting at two screenshots side by side.

In the MCP Inspector web client, the Tools tab has a **History** panel that keeps up to 20 runs per tool, and it offers two actions for this problem. Ticking two runs and choosing **Compare** shows a diff of both their arguments and their results, which settles whether the inputs matched. **Re-run** loads a past run's arguments back into the form and sends them again, so he can repeat the exact call without retyping it and then compare the new run against the old one.

Both runs must come from the current session, because disconnecting or switching servers clears the history.